`gcloud auth application-default print-access-token` supplies the credential for List Deployment Runs on Google Cloud (Anthropic managed). The command outputs a Google access token, which curl sends as the bearer token in the `Authorization` header, in the spot where a Claude API request would put an Anthropic API key. List Deployment Runs is the beta Managed Agents endpoint that returns deployment run records, served on Google Cloud from `claude.googleapis.com`.

```bash
-H "Authorization: Bearer $(gcloud auth application-default print-access-token)"
```